**Connecting as a member after an Owner adds a connector**

After an Owner on a Claude Team or Enterprise plan adds a remote Model Context Protocol (MCP) server in organization settings, members still connect individually. Look for the entry labeled as custom. When it displays **Connect**, click that, and complete a sign-in should the server request one. The place to find this custom connector is your own list of connectors, at claude.ai/customize/connectors/yours.